**Q: New to this. I see a version header and a beta header on session deletion requests but have no idea what to put in them. Help?**

Copy the values that Anthropic's own examples for the beta Delete Session endpoint (`DELETE /v1/sessions/{session_id}`) use:

```bash
-H 'anthropic-version: 2026-10-21' \
-H 'anthropic-beta: managed-agents-2026-04-01'
```

The two dates are different, which makes them easy to swap by accident: `2026-10-21` belongs to `anthropic-version`, while `2026-04-01` is the tail of the Managed Agents beta name. The same pair appears in the curl examples for the Claude API, for Claude Platform on AWS and for Google Cloud (Anthropic managed). Both headers are listed as optional for this endpoint.